A trial run without blinding can still limit bias by blinding the outcome assessment and the data analysis. Its protocol should also explain why the design is open-label: there may be regulatory precedent for the indication, blinding may be infeasible, as with a device versus medical therapy, or the endpoint may be objective and not susceptible to bias. Both the justification and the mitigation are requested for Section 6.4 by the clinical-trial-protocol skill in Anthropic's anthropics/healthcare repository.